# Decision Guide: Which Variables Does a Scribe Batch Job Need?

This guide covers batch jobs in the scribe skill of the Zoom plugin, a partner-built Claude plugin in Anthropic's `knowledge-work-plugins` GitHub repository. The skill's environment-variable reference attaches a different condition to each batch and webhook variable, so the questions below sort out which ones apply.

**Where does the input come from, and where do transcripts go?**
`S3_INPUT_URI` names the input prefix or file URI, and `S3_OUTPUT_URI` names the output transcript destination. The reference rates both as "Usually" required for batch. You choose their values yourself, from your own cloud storage path design.

**Is the job using pre-signed access?**
- If it is not, set the two AWS credentials, `AWS_ACCESS_KEY_ID` and `AWS_SECRET_ACCESS_KEY`.
- If it is, the stated condition for requiring those two variables does not apply.

**Is a session token needed?**
`AWS_SESSION_TOKEN` is a temporary credential token, and the reference lists it as "Often" required for batch. The AWS values are obtained from IAM or as STS-issued temporary credentials, IAM and STS being AWS services.

**Should Zoom send batch notifications to you?**
A webhook is a callback address that receives notifications. `WEBHOOK_URL` is optional and holds the public HTTPS callback for batch notifications. The address should be a public HTTPS endpoint that you control.

**Will you verify the callbacks?**
`WEBHOOK_SECRET` is the HMAC secret (a key for checking message signatures) used to verify Zoom callback signatures. Its status is "Optional but recommended", which is a stronger rating than the plain "Optional" given to `WEBHOOK_URL`.